EFS setup has a special rule for a company that has a Business Associate Agreement (BAA) with Anthropic together with Legacy Zero Data Retention (ZDR). Such a company should use Enterprise Frontier Safeguards, the ZDR beta for Claude's most capable models, in a new organization. It must not confirm that its current organization is free of protected health information (PHI). That prohibition applies to both channels, the Verification Portal and the account team.